A DevOps lead is setting permissions for an agent that prepares release notes. She isn't sure how much access the task needs, and she wants more than a feeling that her rules say what she intended.

Anthropic suggests a sequence for teams using NVIDIA OpenShell, the open source runtime software that blocks any agent action unless a rule allows it:

1. Start with narrow permissions.
2. Review the log, where OpenShell records every decision it allows or blocks.
3. Use Claude to tighten the rules toward the least access the task needs.

OpenShell's policy prover then uses mathematical proof to confirm what the agent can reach under the rules the team wrote. The proof concerns those written rules, and it gives the lead a check on what they leave reachable. Anthropic described this approach in its September 28, 2026 post on its collaboration with NVIDIA.